**A colleague insists the long prompt from the frontend-design skill is mandatory for decent UI output. Is that still true on Claude Opus 4.8?**

That advice dates from earlier models. For those, Anthropic recommended the lengthier snippet in the [frontend-design skill](https://github.com/anthropics/claude-code/blob/main/plugins/frontend-design/skills/frontend-design/SKILL.md) as a way to avoid "AI slop", the name users give to generic-looking design patterns.

Claude Opus 4.8 needs less frontend design prompting than previous models to steer clear of that look. It generates distinctive, creative front ends from more minimal guidance, so a short paragraph on fonts, color schemes and layouts to avoid can do the job. The model does keep a persistent default style of its own (cream backgrounds, serif display type), which takes a concrete spec or a propose-options step to change.